A tax-preparation startup inherited an integration whose prompts all end with "work it out on scratch paper first, but keep it short." The developer wants to replace that plea with a real API setting for Claude's reasoning.

Extended thinking in the Claude API is one feature to examine. It has its own parameters, among them `budget_tokens`, and that parameter comes with requirements, so a value should be checked against them before it ships. The requirements, the other parameters and usage examples are published at `https://platform.claude.com/docs/en/build-with-claude/extended-thinking.md`. A docs URL ending in `.md` returns Markdown, so a terminal is enough:

```bash
curl https://platform.claude.com/docs/en/build-with-claude/extended-thinking.md
```

Thinking configuration in the Claude API differs per model, so the developer should also confirm how the chosen model is configured at `https://platform.claude.com/docs/en/build-with-claude/thinking.md`.